`X-Stainless-Read-Timeout` is an HTTP header that the Anthropic Ruby SDK client began sending in version 0.1.0-alpha.1, released on 2025-04-08. The same alpha release of anthropic-sdk-ruby made the client's timeouts configurable. Its release notes listed the two items as separate client features: one let developers set timeouts, and the other added the header to what the client sent.